**Does the per-user report only give one big token number, or can I see input versus output?**

You get a breakdown. Each row from the legacy Get Per-User Token Usage endpoint (`GET /v1/organizations/analytics/user_usage_report`, Claude Enterprise plan, `read:analytics` scope) reports tokens in five fields:

- `uncached_input_tokens`: input tokens processed without the cache.
- `cache_read_input_tokens`: input tokens read from the cache.
- `cache_creation`: an object holding input tokens used for cache creation.
- `output_tokens`: tokens generated.
- `total_tokens`: the count across all token types.

The default `order_by` sorts on `total_tokens`. In the example row, one user has 1284500 uncached input tokens, 3200000 cache reads, 891000 output tokens and 5377000 in total.